**Seeing Claude Code usage per developer through Claude apps gateway**

To break down Claude Code usage by person, an organization running Claude apps gateway doesn't need OpenTelemetry settings on each developer's machine. Claude Code's telemetry consists of OTLP metrics, logs, and traces, the last being opt-in. The per-person grouping depends on how the session was authenticated: when the developer signed in with `/login`, every export from the CLI is tagged with that person's identity as authenticated by the identity provider. The attribute names are `user.id`, `user.email`, and `user.groups`.